**A green light for the account, not for the travel agencies**

An itinerary-builder for tour operators serves about sixty agencies from one AWS account, and a newsletter draft already says that none of their prompts will be kept. The author's evidence is that Anthropic approved the account.

That reading is wrong. When a company sets up zero data retention (ZDR) for its end customers on Amazon Bedrock, the approval concerns the AWS account alone. It doesn't establish that any agency qualifies, and not all end customers are eligible.

The company still has three jobs before it opts in:

1. Get the list of eligible end customers through the eligibility check.
2. Mark each eligible one.
3. Move the traffic of all remaining agencies out of the account.

The newsletter also has to wait: customers shouldn't be told that ZDR applies until the Anthropic account team confirms that it is on.